**Reading and updating the repositories of a Claude Tag bundle**

To find out which repositories a Claude Tag bundle has, or to change them, a caller supplies the bundle's ID in /v1/organizations/claude_tag/bundles/{bundle_id}/repositories and uses GET or POST. The result is typed `BetaClaudeTagBundleRepositories` whichever verb is used. Users of the Anthropic TypeScript SDK will find just two beta methods for this, `retrieve` and `update`, on `client.beta.organization.claudeTag.bundles.repositories`, with no `create`, `list` or `delete`.

```typescript
const { repositories } = client.beta.organization.claudeTag.bundles;

await repositories.retrieve(bundleID, { ...params }); // GET
await repositories.update(bundleID, { ...params });   // POST
```